A service that expects its API key in an `Authorization` header after the word `Bearer` needs that whole string stored, scheme included. When you give such a key to a Claude Tag Bundle from Python, you put the full text in `value` under an `auth` object of type `bearer`. The method that does this is `credentials.create` in the beta Claude Tag API, available to Claude Enterprise organizations only. Its first argument is the Bundle's `capp_` ID.

```python
import os
import anthropic

client = anthropic.Anthropic()
secret = os.environ["BILLING_API_KEY"]

client.beta.organization.claude_tag.bundles.credentials.create(
    "capp_011CZkZjLP1cWxj5EtMmdgbq",
    display_name="Billing API",
    allowed_hosts=["billing.example.com"],
    auth={
        "type": "bearer",
        "headers": [{"name": "Authorization", "value": f"Bearer {secret}"}],
    },
)
```